**Q: Browsers sometimes refuse to play sound on their own. How can my Zoom Video SDK web app detect that, and what's the fix?**

The Zoom Video SDK for Web fires `auto-play-audio-failed` when the browser blocks audio auto-play. The Zoom plugin, a partner-built Claude plugin in Anthropic's knowledge-work-plugins repository, lists it among the audio events that an application must handle. Its example responds by showing a button that the user clicks to enable audio. The callback in that example takes no payload argument and makes a single call to the app's own UI function:

```javascript
client.on('auto-play-audio-failed', () => {
  // Show button for user to click to enable audio
  showAudioEnableButton();
});
```